A controlled test of agentic workflows on real enterprise tasks was what Thomson Reuters gained by starting small, according to its CTO, Joel Hron. Rather than an immediate enterprise-wide push, the company chose a handful of participants from employees already highly skilled with Claude. The product they trialed, once it became available in early access, was Cowork, Anthropic's agentic tool for non-technical knowledge work.